**A recurring Claude Tag job lost access to its repository**

*Q: Repo was unreachable during a recurring Claude Tag job. Is the job dead now?*

Not after a single miss. When a recurring scheduled job in Claude Tag can't reach its GitHub repository, it skips that run and tries again at its next scheduled time. The job disables itself only after three consecutive failed runs that span at least an hour. Both parts of that rule count: the three failures must come in a row, and they must cover an hour or more. If your job has reached that point, it has turned itself off. This retry behavior belongs to recurring jobs only, since a one-time job is disabled on its first failure.